# How to set up the Python client for an agentic search benchmark

These steps prepare the Messages API harness from the Claude Cookbook notebook of June 25, 2026, which reproduces Claude's published DeepSearchQA and BrowseComp scores.

**1. Check the environment.** Use Python 3.11+ and version 0.111.0 or later of the `anthropic` Python SDK. Your Anthropic API key must have access to three server tools: `web_search`, `web_fetch` and `code_execution`.

```
pip install -U "anthropic>=0.111.0" pandas python-dotenv
```

**2. Name two models.** One answers the questions and the other grades the answers. Leave the grader unchanged when you swap the model under test, because a fixed grader keeps scores comparable.

```python
MODEL = "claude-sonnet-5-5"
GRADER_MODEL = "claude-opus-4-6"
```

**3. Give the client a long read timeout.** Server-side tools run within the request, so one streamed call may execute tools in the sandbox for many minutes before the first token appears. The harness allows 60 minutes.

```python
import anthropic

client = anthropic.Anthropic(
    max_retries=20,
    timeout=anthropic.Timeout(5.0, read=3600.0, write=600.0, pool=600.0),
)
```

When you stream, `read=3600.0` caps the wait for each event and not the duration of the entire response. In practice it matters only for the silence ahead of the first event.

**4. List the betas.** Two features of the harness are enabled as Messages API betas. Server-side compaction, in which the API summarizes the history once the conversation reaches a trigger threshold, uses `compact-2026-01-12`. Task budgets use `task-budgets-2026-03-13`.

```python
BETAS = [
    "compact-2026-01-12",
    "task-budgets-2026-03-13",
]
```